Seeing `status.type` set to `closed` doesn't tell a team whether its answer counted. A Safety Case in the Safety Cases API (beta, part of Anthropic's Compliance API) closes as `responded` when Anthropic has your response. It closes as `window_ended` when 7 calendar days from `created_at` passed with no valid response, and as `ended_by_anthropic` when Anthropic ended it earlier than that. New close reasons may be added later. To learn which outcome applies to a case, read `status.reason.type`.